**Where a "don't ask again" approval is stored**

Suppose Claude Code asks whether it may run a command and you answer **Yes, and don't ask again**. That choice becomes a saved permission rule that covers nobody but you, because it lands in `.claude/settings.local.json`. The same reasoning applies when you want to add a rule or hook by hand without imposing it on other people working in the repository. Scope in Claude Code follows the file that holds the rule, and the two files that are yours alone are the local one just named and `~/.claude/settings.json`.